Budgeting for an agent that runs shell commands through Claude means counting more than the conversation text. Whatever the commands print to stdout or stderr, any error messages, and the contents of large files all consume tokens in amounts that depend on the work. A per-model tool use system prompt is also added, because it accompanies any request with a tool present. The remaining item is the definition of the bash tool itself, the Claude API client tool behind those commands.